**Does reasoning survive a mid-conversation switch from Claude Fable 5.2?**

*If we roll a live conversation back from Claude Fable 5.2 to Claude Fable 5.1, the API would complain if something were lost, wouldn't it?*

It wouldn't. Certain model switches discard the conversation's earlier reasoning and return no error, and going back to Claude Fable 5.1 is one of them. Claude Fable 5.1 can't read thinking blocks that Claude Fable 5.2 produced. A request that comes back without an error therefore doesn't show that the reasoning carried over.

Claude Mythos 5.2 treats thinking blocks the same way as Claude Fable 5.2. Whenever you plan to move a conversation onto or off either model, first confirm whether that particular switch preserves the reasoning.